A Claude Code user who wants no background agents and no agent view has two equivalent controls. Either one switches off four things: `claude agents`, `--bg`, `/background`, and the on-demand supervisor. The setting that does this is `disableAgentView`. The environment variable that does the same job is `CLAUDE_CODE_DISABLE_AGENT_VIEW`, given the value `1`. Placed under the `env` key of `~/.claude/settings.json`, it applies every time `claude` runs:

```json
{
  "env": {
    "CLAUDE_CODE_DISABLE_AGENT_VIEW": "1"
  }
}
```